**Questions and Answers About the AppTweak API Listing on the Claude Marketplace**

*Who is the AppTweak API plugin for?*
It is for developers building on the AppTweak API. That description comes from apptweak-api-guidance, one of the plugin's included components.

*Is it the only AI plugin from AppTweak?*
No. According to apptweak-api-guidance, there are two AppTweak AI plugins. One is AppTweak API, the developer-oriented plugin. The other is the AppTweak plugin, which is for interactive analysis of AppTweak data. The guidance component covers both and explains when each applies.

*What does the Verified label on the listing mean?*
Verified is the plugin's developer tier. Plugins with this tier come from developers whose identity has been verified by Anthropic. The developer named on this listing is AppTweak.

*Under which categories does the plugin appear?*
The Claude marketplace places AppTweak API in two categories: Engineering and APIs.

*What can a developer do with it?*
Working from a coding agent, a developer can look through the AppTweak API documentation and run API requests.

*What does the plugin connect to?*
Its other component, the AppTweak API MCP, connects to app.apptweak.com. Together with apptweak-api-guidance, it makes up what the listing shows as included in the plugin.